**Can any organization call the Claude Tag API, or is it restricted? We're on the fence about building against it.**

It is restricted. The Claude Tag API is available to Claude Enterprise organizations only, so first confirm that your organization is one. The API is also still in beta, and its beta header value is `experimental-claude-tag-2026-10-21`. Both conditions matter when you plan an integration: an organization outside Claude Enterprise can't use the API, and an Enterprise organization that does use it is working with a beta feature identified by that header.